`read:compliance_user_data` gives a Compliance Access Key no power to delete in the Claude Compliance API. A `DELETE` on chats, files, projects or code artifacts with only that scope fails with a 403 `permission_error`:

```text
Missing required scopes. Got: ['read:compliance_user_data'] Needed: ['delete:compliance_user_data']
```

The fix is a new Compliance Access Key with `delete:compliance_user_data` selected, since a key's scopes cannot change after creation. The separation exists so that read-only audit keys cannot remove content.